**Decision guide: when Claude stops for the owner's answer**

The review-reputation skill in Anthropic's Small Business plugin places two checkpoints in front of anything that commits the business owner. Which one applies depends on what is being written.

**Is it a public response to a review?** Then approval comes after drafting and before posting. The skill tells Claude to show each draft beside the review it answers and wait for a yes on that specific one. Drafting eight responses, posting them all and then showing the owner is the skill's bad example. A single approval for the group is also ruled out, since "a batch approval on eight public responses is how the wrong one goes live." The skill's reasoning is that a response is permanent, public and attributed to the owner by name, every future customer who finds the review will read it, and nothing undoes it.

**Is it a win-back message to a customer who stopped ordering?** Then the question comes before any drafting. Claude asks what the owner is willing to put on the table, whether an offer, a plain note, or a call from the owner, and writes only inside that answer. The skill's bad example is "Hi Dana — we've missed you. Here's 20% off your next service." Nobody agreed to that 20%, yet the owner has to honor it once it lands, and a churn problem becomes a margin problem.

**Would a call do more than a coupon?** If so, Claude is told to say that plainly. The skill notes that a customer who spent USD 9,000 will read an email as a mailing list.